**Q: Lint commands for claude-for-msft-365-install before a commit?**

The plugin's `verify` skill, in Anthropic's anthropics/financial-services repository, defines a lint gate of two commands:

```bash
python3 scripts/check.py           # from the REPO ROOT, not the plugin dir
bash -n claude-for-msft-365-install/scripts/<script>.sh
```

Location matters for the first one: run `check.py` from the repository root, not from inside the plugin directory. It lints every manifest, and it also self-installs the pre-commit hook that patch-bumps `.claude-plugin/plugin.json`. The skill says to run `check.py` before committing. In the second command, replace `<script>` with the name of the shell script being checked.